`managed-agents-2026-04-01` is the beta header required for using self-hosted workers with Claude Managed Agents. A self-hosted worker is a process that claims sessions from a work queue and runs their tool calls in a sandbox that you host. Beta headers give access to features before they join the standard API, and prebuilt self-hosted workers are in beta on every model, on the Claude API and on Claude Platform on AWS. The exact value is:

```
managed-agents-2026-04-01
```